`docker compose stop tunnel-client && docker compose down` stops a departing Docker Compose install of a Claude Enterprise MCP tunnel by halting the tunnel client and removing the containers. Run it in the install's deployment directory, then remove any daily renewal of the install from the host's schedule. If `docker compose ls -a` shows other projects from this directory, repeat the command for each one, adding `-p <name>` after both uses of `docker compose`:

```bash
docker compose -p <name> stop tunnel-client && docker compose -p <name> down
```